**Q: I'd love Claude to get a special note whenever my Claude Code session lands on an Opus model. How does a hook actually pass text to Claude?**

Use a `PostModelSwitch` hook, which runs after the session's model changes (Claude Code v2.1.251 or later). It has two ways to hand Claude text: print plain text to stdout and exit 0, or produce JSON output containing an `additionalContext` string. Either way, Claude Code sends the text along with the next request after the switch. The plain-text route looks like this:

```json
{
  "hooks": {
    "PostModelSwitch": [
      {
        "matcher": ".*opus.*",
        "hooks": [
          {
            "type": "command",
            "command": "echo 'On Opus, delegate implementation work to subagents and keep this conversation for planning and review.'"
          }
        ]
      }
    ]
  }
}
```

The matcher is compared with the canonical name of the model the session switched to.